**Why do `git worktree add` and my `glab config` commands fail with read-only errors when Claude Code's sandbox is on?**

Both come from Claude Code 2.1.323. In the sandbox on macOS and Linux, `git worktree add`, `move` and `remove` now fail read-only. Commits fail the same way in any worktree the session wasn't started in or given, and that holds even for a worktree located inside the project. Separately, inside the Bash sandbox, `glab config set` fails read-only when it has neither `--global` nor `--host`, and so does `glab config edit --local`. For those two `glab` commands, the changelog says to run them outside the sandbox.